Anthropic Human Review gets turned off in the very Admin API request that attaches a customer's bucket, when a platform enables Enterprise Frontier Safeguards (EFS) in an already linked workspace. A linked workspace is one tied to a single customer's user profile. The two changes aren't split across calls. The credential for that request must be able to attach storage, and the procedure isn't available for a workspace on Legacy zero data retention (Legacy ZDR).